**Is Claude Managed Agents generally available yet? Our team deploys through Amazon Bedrock and I assumed the session examples would run unchanged there.**

It is still in beta everywhere it is offered, and its beta header is `managed-agents-2026-04-01`. Four platforms carry the beta: the Claude API, Amazon Bedrock, Claude Platform on AWS, and Claude Models on Google Cloud (Anthropic managed).

Your assumption about Bedrock needs correcting. Most of the standard code samples for starting a session require changes on Amazon Bedrock, and some parts of the session documentation don't apply there at all. Read Anthropic's guide "Claude Managed Agents for Amazon Bedrock" before adapting those samples. Note that Amazon Bedrock and Claude Platform on AWS are listed as separate platforms; this caveat is stated for Bedrock.